**Q: European patents in the ip-legal portfolio skill: when are annuities due?**

The portfolio skill in the ip-legal plugin of Anthropic's claude-for-legal repository says that annuities on EPO and national patents are typically due annually, counted either from filing or from national phase entry. It qualifies this by stating that national rules vary and must be confirmed per jurisdiction, so the annual pattern is a typical case and not a rule for every country.

The skill's deadline rules reflect publicly available requirements as of its build date, and it directs users to check the relevant national registry before filing or paying.